**Decision guide: does Claude Code's Bash sandbox cover what you need?**

Bash sandboxing applies to the shell commands Claude runs in Claude Code. Enforcement comes from your operating system, and it concerns two things above all: where commands write files and which network hosts they reach. Match your need to one of the cases below.

**You want commands to keep their writes in a few places.** The default already does this. Without any setting changed, a sandboxed command can write to your working directories, to the temporary folder at `$TMPDIR`, and to some other folders. Other folders can be allowed through sandbox setup.

**You want commands to reach a particular server.** Put the host on the allowed list. A host means a website or server identified by its domain, for instance `example.com`. Nothing is on the list at first.

**You want to know what happens with an unlisted host.** Look at your permission mode. It determines which of three outcomes follows: you are asked, the command connects, or the command is blocked. An empty allowed list alone doesn't tell you which.

**You want Claude itself kept from reading a credential folder.** The sandbox is not sufficient. Its default list of hidden credential locations (macOS, Linux, and WSL2; v2.1.341 or later; left readable in some Claude Desktop sessions) affects only sandboxed commands. For Claude's Read tool, write a permission deny rule such as `Read(~/.aws/**)`.

**You want hooks or MCP servers contained.** The hidden list doesn't reach them. They run outside the sandbox, as unsandboxed retries do, and a repository you trust can read hidden locations through them.